Two separate limits govern requests for remote session data in the Claude Enterprise Compliance API. One is the rate limit shared across the Compliance API, and the other is an additional request budget specific to the remote session endpoints. Both kinds of call draw on both limits, and both need a Compliance Access Key scoped to `read:compliance_user_data`. The call that lists session metadata is `GET /v1/compliance/apps/sessions/remote`, and the call that fetches one session's transcript is `GET /v1/compliance/apps/sessions/remote/{session_id}/messages`.